On-demand compaction in the Claude API (beta) works in two steps. First, whenever the application wants older turns summarized, it sends a request carrying the beta header `compact-2026-09-04` and the top-level `compaction` parameter. Second, it takes the block that comes back and puts it first in `messages`, in place of the messages that the block summarizes. This kind of compaction is not available with message threads.